**How do I check that PR Steward works after setup?**

Run a test pull request. Open it from an account that meets two conditions: it has write access to the repository, and it's covered by **Runs for**, the setting on the Claude Ship page that controls whose pull requests PR Steward handles. Then post this comment:

```
@claude steward
```

You should see the `claude-pr-steward-watching` label show up on the pull request. A comment with the heading **Claude PR Steward** should follow as well, except when you've muted PR Steward. If the label never shows, move on to troubleshooting PR Steward.